Testing an MCP server that is reached by URL starts with launching that server separately. The evaluation is then pointed at it with `-u`, and any HTTP header, such as an authorization token, is passed with `-H`; several headers take several `-H` flags. A Streamable HTTP server uses this command, whose URL and token are placeholder values:

```bash
python scripts/evaluation.py \
  -t http \
  -u https://example.com/mcp \
  -H "Authorization: Bearer token123" \
  evaluation.xml
```

Switching to `-t sse` covers a Server-Sent Events server. Both forms run the evaluation harness that Anthropic includes in its mcp-builder skill.